A platform lead at a software consultancy hears that the geographic settings for where Claude runs inference were changed last week. The current configuration is visible, but she wants to see what it was before and which setting moved.

The Compliance API activity feed logs this as `org_data_residency_updated`, meaning the organization's inference data residency settings were updated. She can fetch it with:

```
GET /v1/compliance/activities?activity_types[]=org_data_residency_updated
```

The activity has an optional `updates` array. Each object in it has a `type` naming the setting that changed: `"allowed_inference_geos"`, `"default_inference_geo"` or `"unspecified"`. Two optional strings give the comparison she is after. `previous_value` holds the setting's value immediately before the change, and `current_value` holds it immediately after. Either string may be null.